**`mcp-publisher login http` and where the verification fetch comes from**

`mcp-publisher login http` is the CLI command that authenticates a publisher to the official MCP Registry (in preview) using HTTP authentication, a domain-based method built on a file hosted at `/.well-known/mcp-registry-auth`. Running the command causes the Registry to fetch that file from its own infrastructure. The publisher's computer does not perform this fetch. A `curl` of the file that works locally is therefore no proof that the login will succeed, since the endpoint has to be reachable by the Registry itself.